Sam types `/resume` in a Claude Desktop SSH session and sees three saved Claude Code conversations from his project folder on a Linux host, but not the long one he wanted. He remembers opening that conversation once under his Claude sign-in before switching back to Amazon Bedrock.

That single visit is the cause. Claude Desktop, which supports resuming from 6.28899.6, offers a host-saved session only when the whole session ran on Amazon Bedrock. It leaves out any session that holds a reply from another provider, and any session that was ever opened under a Claude sign-in. Returning to Amazon Bedrock afterward doesn't qualify it again. For conversations he expects to continue in Claude Desktop, Sam keeps them on Amazon Bedrock from the first message to the last.